**Step EX-5 of tres-wallets-upload: final review**

Step EX-5 of the tres-wallets-upload skill, part of the TRES Finance plugin for Claude Code, is the final review before exchange accounts are created. Claude presents a plain-text summary of every queued account:

```
Ready to connect the following exchange accounts to Tres Finance:

1. My Binance Account (BINANCE_EXCHANGE)
2. Kraken Main (KRAKEN)

Shall I proceed?
```

It then waits for explicit confirmation from the user, such as "yes", "confirm" or "go ahead".